Exchange accounts marked `isExchange: true`, wallets on non-EVM chains (Bitcoin, Tezos, Tron and others) and wallets with no asset balances are all left out when TRES Finance balances are compared with DeBank. Validation requires three conditions together: a `0x...` address, an EVM platform and `isExchange: false`. This wallet classification is defined by `tres-asset-balance-validation`, one of the skills in the TRES Finance plugin for Claude Code.